**Q: Is it true the commerce-agents merchant MCP server won't listen on anything but loopback out of the box?**

That's true. The merchant-mcp-server in anthropics/commerce-agents refuses any host other than loopback, and it listens at `127.0.0.1:8201/mcp` when started as documented. The check lives in `commerce_common.mcp_server`. There is one exception: setting `MERCHANT_MCP_UNSAFE_ALLOW_NO_AUTH=1`. Setting that variable is a statement that your authenticating gateway sits in front of the server, so it belongs only in a deployment where such a gateway exists. During development you can leave the server on loopback and reach it through an HTTPS tunnel that terminates there and rewrites the `Host` header to `127.0.0.1:<port>`.